**Decision Guide: Which Part of Windsor.ai for CRM & Pipeline Fits the Task?**

*First, check the platforms.* The Claude marketplace listing for the Windsor.ai for CRM & Pipeline plugin says it works with Meta Ads, GA4 (Google Analytics 4), Google Ads, TikTok Ads, LinkedIn Ads, Microsoft Ads, GoHighLevel, HubSpot, Salesforce, Pipedrive, Zoho CRM and ActiveCampaign.

*If the goal is to find leads nobody has followed up,* use `/new-leads`. Besides those leads, it lists new leads and contacts from the last 7 days with their source, owner and stage.

*If the goal is a view of the sales pipeline,* use `/pipeline-report`. It organizes the pipeline by stage, value and owner, from HubSpot, Salesforce, Pipedrive, GoHighLevel, Zoho or ActiveCampaign.

*If a record in the CRM (customer relationship management system) needs to change,* the crm-manage skill applies. It makes confirmed changes through Windsor.ai in HubSpot, Salesforce, Pipedrive and GoHighLevel. Examples include creating companies, tasks and notes, upserting contacts, and creating or updating contacts and deals in HubSpot.

*If the question is what each campaign's results cost,* use `/cost-per-lead`. For every ad campaign it gives the cost per lead, per opportunity and per won deal, matching campaigns to CRM contacts by UTM campaign, the campaign label in a tracked link.

*If the work concerns an ad account itself,* choose by platform. The facebook-ads skill analyzes and manages Meta Ads, meaning Facebook and Instagram ad placements. The google-ads skill does the same for Google Ads, including campaign, ad group or keyword metrics. Both run through Windsor.ai.